**Zoom bot buttons: what style options are there?**

Three, according to the Team Chat skill in the partner-built Zoom plugin (in Anthropic's knowledge-work-plugins repository): Primary, Danger and Default. Buttons in a Zoom chatbot message card live in the `actions` component, and each button in its `items` array takes a `style` alongside its `text` and `value`. The skill's build notification example uses two of the three styles, giving Primary to a "View Logs" button and Default to a "Dismiss" button:

```javascript
{
  type: 'actions',
  items: [
    { text: 'View Logs', value: 'view_logs', style: 'Primary' },
    { text: 'Dismiss', value: 'dismiss', style: 'Default' }
  ]
}
```

Danger is the third style in the skill's list.